# Design note: input guards on mocked tools in Claude Code plugin evals

A mock file in a `claude plugin eval` suite stands in for one MCP tool. Its `expect` frontmatter key, unset by default, guards the input that Claude sends to the tool.

**Shape.** `expect` is a map whose keys are dotted input paths. Each value takes one of four forms:

| Form | Example value |
| :- | :- |
| Type name | `string`, `number`, `boolean`, `array`, `object` |
| Regex | `/^[a-z]+$/` |
| Literal | `open` |
| List of allowed literals | `[open, closed]` |

**Consequence of a violation.** One offending call aborts the run with a score of 0. The report marks it `aborted` and gives the server, tool and reason.

**Placement.** Guards belong on the individual `<tool>.md`. The optional `_server.md` is a single `type: agent` mock answering the tools listed in its `tools:` key, and an `expect:` there is a load error unless that list holds one tool. A `<tool>.md` takes precedence over `_server.md` for the same tool.

**Regex limits.** Claude Code checks each pattern when it loads the suite. The dialect allows literal characters, `.`, escapes such as `\d`, classes such as `[a-z]`, an optional leading `^` and trailing `$`, and the flags `i` and `s`. The quantifiers `*`, `+`, `?` and `{m,n}` may apply only to a single character, escape or class. Groups, alternation, backreferences, lookaround and other flags stop the case from loading; it scores 0 and the error names the pattern. A list of literals replaces alternation.

**Length.** Every pattern checks values only up to a maximum length, and anything longer counts as a violation. Quantifiers can reduce that maximum while a leading `^` increases it, which favors anchored patterns with few quantifiers.